A backend developer at a healthcare company is designing a service on the Claude Platform. He wants to reuse long prompts efficiently, let the model look things up online, and get responses in a predictable format, and he needs to know whether those capabilities fall within the HIPAA-ready offering. All three do. The HIPAA-ready feature set in the Claude Platform's Messages API includes prompt caching, web search, and structured outputs. Anthropic adds that coverage is expanding over time, so the set is expected to grow beyond those named features. For any other Messages API capability, the developer should confirm its status before relying on it. Healthcare customers on the Claude Platform can also sign a BAA (Business Associate Agreement) with Anthropic.